Working on files in place, with nothing to upload and nothing to download, requires a mode of Claude that can reach the folders on a person's computer. In that mode the person hands over a folder, Claude reads and writes the files at their existing location, and the results land beside the input files. Local folder access of this kind belongs to Claude Cowork and is not part of Claude Chat.